An engineering manager wants to cap how many cards can sit in one column and to group rows by person. The Canopy build plan, in Anthropic's archived `riv2025-long-horizon-coding-agent-demo` repository, has fields for both in its Kanban board Zod schemas. `BoardColumnSchema` has an `id`, `name`, `statusCategory`, `sortOrder`, an optional non-negative integer `wipLimit` (a work-in-progress limit) and an optional `color`. `BoardSchema` has a `name` (default `'Board'`), `columns`, an optional `filterQuery` and `swimlaneBy`, which defaults to `'none'`.

Boards have no Create schema, so the update shape is written out as its own object of optional fields:

```typescript
export const UpdateBoardSchema = z.object({
  name: z.string().optional(),
  columns: z.array(BoardColumnSchema).optional(),
  filterQuery: z.string().optional(),
  swimlaneBy: z.enum(['none', 'assignee', 'epic', 'priority']).optional(),
});
```

The manager would set `wipLimit` on the column and `swimlaneBy` to `'assignee'`.